SEP-1865 is the foundational proposal for MCP Apps, the official extension that brings interactive user interfaces to the Model Context Protocol (MCP). It was proposed on 2025-11-21. The proposal unified two existing approaches, that of MCP-UI and that of the OpenAI Apps SDK. The MCP Apps Working Group lists SEP-1865 among its resources as the proposal on which the extension is founded.